A video-transcoding company's coding agent delegates everything to copies of itself. The copy that is asked to review keeps editing files, and the copy that is asked for tests rewrites the encoder.

Sub-tasks that call for different skills, such as code review and test writing, fit dedicated specialist agents in a Claude Managed Agents multiagent session (beta). A specialist is a separate agent with its own model, a narrow `system` prompt and only the tools it needs. The lead lists each one by ID in its roster, the set of agents it may delegate to, next to `{"type": "self"}`.

In the Python SDK, create `reviewer` and `test_writer` with `client.beta.agents.create`, for example on `claude-sonnet-5-6`. Enable only `read`, `glob` and `grep` for the reviewer, and tell the test writer not to edit non-test code. Then give the lead:

```python
multiagent={"type": "multiagent_20261001",
            "subagents": {"type": "enabled",
                          "predefined_agents": [reviewer.id, test_writer.id, {"type": "self"}]},
            "workflows": {"type": "enabled"}}
```